**Dave Peacock on what AI is for**

Dave Peacock, CEO of the retail services company Advantage Solutions, described AI as "an enabler" in Anthropic's case study on the company's Claude deployment. He named three effects. AI lets teammates do more meaningful work, he said, and it lets leaders make faster and better decisions. Increasingly, in his view, it will let Advantage show up for customers in ways that set the company apart.